**Writing a parser for Safety Notice files. Schema?**

In Enterprise Frontier Safeguards (beta), a Safety Notice is Anthropic's message about your Safety Cases (requests to investigate messages) or your organization. This sample has a shortened `message`:

```json
{
  "schema_version": 1,
  "id": "rvn_01Jt5Yw2MnQx8VbK4zRcHd6F",
  "case_ids": ["rvc_01Hq3Zt8KpWv5NcR2yLbXs7D"],
  "kind": { "type": "response_requested" },
  "created_at": "2026-11-27T18:00:00Z",
  "message": "Anthropic has found no valid response to the Case in case_ids.",
  "respond_by": "2026-11-30T18:42:07Z"
}
```

The `id` begins with `rvn_` and names the file. `case_ids` lists the Safety Cases involved, and an empty list means the notice is about the whole organization. `kind.type` is one of `response_requested`, `warning`, or `question`. `message` runs to at most 2,000 characters and never quotes a Transcript, the copy of a message's prompt and response. `respond_by` is the requested answer time or `null`.